**Q: The artifact Claude Tag published for our team has a stale chart. Does the person who first asked for it have to request the fix?**

The change doesn't have to come from them. A Claude Tag artifact, the claude.ai-hosted page whose link Claude posted in your Slack thread, can be updated in two ways. You can ask Claude in the Slack thread, or you can send Claude a comment on the page. Anyone who can post in the channel can send that comment, so a teammate who spots the stale chart can raise it right on the page.